Three IDs sit in a notes file, starting with `fdis_`, `svac_` and `wrkspc_`, and a developer at a coffee roaster cannot recall where each belongs. They are for letting a tasting-notes generator on Compute Engine use the Claude API through its Google service account.

All three go into a Workload Identity Federation rule, which binds matching Google tokens to an Anthropic service account. Anthropic's Google Cloud example shows the placement:

```json
{
  "name": "gcp-inference-worker",
  "issuer_id": "fdis_...",
  "match": {
    "audience": "https://api.anthropic.com",
    "claims": {
      "sub": "104892101234567890123",
      "email": "inference-worker@my-project.iam.gserviceaccount.com"
    }
  },
  "target": {
    "type": "service_account",
    "service_account_id": "svac_..."
  },
  "workspace_id": "wrkspc_...",
  "oauth_scope": "workspace:developer",
  "token_lifetime_seconds": 600
}
```

The `fdis_` value names the registered Google issuer, the `svac_` value sits inside `target` as the Anthropic service account, and the `wrkspc_` value picks the workspace. This example grants the scope `workspace:developer` and a token lifetime of 600 seconds.